**Giving a desktop agent a shell, an editor and an in-house lookup**

A developer's agent installs and checks design software on test machines. It currently opens a terminal window with the mouse and types commands into it, and it has no way to query the company's license database.

On the Claude API, other tools can work alongside the computer use tool in a single request. They are listed in the same `tools` array as the computer use entry, which for the current toolset is `{"type": "computer_toolset_20260801"}`. The bash tool and the text editor tool are added this way. Custom tool definitions follow the same pattern, so her license lookup becomes one more item in that array.

Her agent loop can tell the calls apart. Computer actions arrive as `tool_use` blocks carrying `"toolset_name": "computer"`, so she dispatches on the pair of `toolset_name` and `name`, even when a custom tool shares a computer action's name.